When the Anthropic Terraform provider lists Claude Tag's Slack channels, the `anthropic-beta` header always includes `experimental-claude-tag-2026-10-21`, so a configuration has no need to supply that value. The provider's own `betas` values are sent too. For any further header value on this particular read, the `anthropic_beta_claude_tag_slack_channels` data source offers an optional list of strings, also named `betas`, whose contents are added to the others instead of replacing them.